**One API call per bug fix is how I've planned this. Does that hold once Claude has the text editor tool?**

Plan for several calls instead. A task with the text editor tool moves back and forth over the Messages API: Claude requests a `view`, your application returns the result, Claude might then request an edit such as `str_replace` or `insert`, and your application makes the edit and reports back. The exchange ends when a supported model such as `claude-opus-5-6` gives a complete explanation of what it found and what it changed. That explanation follows examining the files and possibly editing them, so some tasks reach it with no edit step at all.